The computer use tool suits work that can tolerate delay. It gives Claude screenshots plus mouse and keyboard control of a desktop, and its latency in human-AI interactions might be too slow compared with a person carrying out the same computer actions directly. For that reason, developers should focus on use cases where speed isn't critical and run them in trusted environments. Background information gathering is one example of a good fit, and automated software testing is another.